`claude-fable-5-2` is the Claude API model ID for Claude Fable 5.2, the step up for the hardest long-running agentic and research tasks. Its pricing is 2x that of Claude Opus 5.6. For most work, including complex agentic coding, the recommended default is Claude Opus 5.6, whose ID is `claude-opus-5-6`. Both models require 30-day data retention, although some organizations qualify for zero data retention (ZDR) instead.